Step 7 of the `rfq-to-quote` skill, part of Anthropic's Claude for Manufacturing plugin, is the design step. Claude is instructed to build an internal estimating model for each line of the request for quote in a new Autodesk Fusion document. Every feature cites where it came from, and a document-integrity check runs both before and after. The step's output is a geometry estimate marked `approval.status: draft`, following `../../shared/contracts/geometry-estimate.md`. Before making its first CAD call, Claude is told to read `reference/design-step.md`.